Two requests reach the developer of a greenhouse climate-report tool on the same day. One needs an unlisted query parameter on an ordinary Claude message call. The other needs a path for which the gem has no method at all.

The Anthropic Ruby SDK treats these as separate cases. When the endpoint has a method but the parameter is undocumented, add it under `request_options:` with `extra_query`, `extra_body` or `extra_headers`, for example `request_options: {extra_query: {my_query_parameter: value}}`. Use trusted input only, because these values override documented parameters of the same name.

When the endpoint itself is undocumented, call `anthropic.request`, which retains authentication and retries:

```ruby
anthropic = Anthropic::Client.new
response = anthropic.request(
  method: :post,
  path: '/undocumented/endpoint',
  query: {"dog": "woof"},
  headers: {"useful-header": "interesting-value"},
  body: {"hello": "world"}
)
```